**Q: I'm writing a parser before I have any test data. Does listing a Claude Tag Bundle's credentials give me a bare array, or is it wrapped in something?**

It's wrapped in an object with two fields. A successful call to the Claude API's beta List Bundle Credentials endpoint, `GET /v1/organizations/claude_tag/bundles/{bundle_id}/credentials`, returns:

- `data`: an array of `BetaClaudeTagBundleCredential` objects, holding the credentials on the current page with the newest first.
- `next_page`: either a string cursor for the following page or null when you have reached the last page.

Have your parser iterate over `data` and type `next_page` as a nullable string. Remember that `data` covers a single page only, so a Bundle with many credentials takes several requests.